Zoom access has three limits, according to the discovery extraction reference of the proposal-builder skill in Anthropic's Small Business plugin. It is read-only. It reaches only meetings the business owner hosted or attended. A recordings list covers a one-month range per call, so older history takes a second, earlier request. When a meeting is not reachable, the skill tells Claude to say which one and ask the owner for the recording or their notes, adding: "never build a proposal on a call you could not read."